**The `needs-auth` MCP server status**

`needs-auth` is a status that the Claude Agent SDK reports for a Model Context Protocol (MCP) server, a server that connects an agent to external tools. It means that Claude Code found no sign-in it can use for that server. There are two fixes. You can pass a token in the server's `headers`, or you can sign in from an interactive Claude Code session. The interactive sign-in has to take place on the same machine and before the agent run starts.